**CIDR ranges in Claude IP allowlisting**

IP allowlisting on Claude Enterprise plans supports CIDR ranges, a notation that describes a block of IP addresses as a base address followed by a slash and a prefix length. Two examples of supported ranges are `10.0.0.0/8` and `2001:db8::/32`. The feature, which controls the IP addresses that can access Claude through an organization, is available for Enterprise plans only.